Paperform is a plugin listed in the Claude marketplace at claude.com/marketplace/plugins/paperform. According to its listing, the plugin lets users create forms, take payments and bookings, get documents signed, automate what happens next and analyse the responses. The listing opens with the line "Create beautiful forms that do more." An "Add to Claude" button on the listing page is the way to add it.